To judge whether a prospect resembles the customers a business wants, five bands are used. Companies in the lowest band, 0–2, are left out. Adjacent companies (3–4) earn a place only when there is strong signal, or evidence of something happening now. Plausible companies that lack something important rate 5–6, those meeting the core criteria but missing on one secondary dimension rate 7–8, and those meeting every criterion rate 9–10. This scale is the fit component of lead-finder, a skill in Anthropic's Small Business plugin. It compares companies with the profile from `icp_method.md` and carries 40% of the lead score.